**Q: I'm adapting the package tracking listener from the Claude Agent SDK email agent demo. How does it work out the shipment's status and which carrier sent it?**

Two small TypeScript helpers in the Package Tracking Watcher handle this. `extractStatus(subject)` lowercases the subject, checks four phrases in order, and falls back to "updated":

```typescript
function extractStatus(subject: string): string {
  const lower = subject.toLowerCase();
  if (lower.includes("delivered")) return "delivered";
  if (lower.includes("out for delivery")) return "out for delivery";
  if (lower.includes("shipped")) return "shipped";
  if (lower.includes("label created")) return "label created";
  return "updated";
}

function extractCarrier(from: string): string | null {
  if (from.includes("ups.com")) return "UPS";
  if (from.includes("fedex.com")) return "FedEx";
  if (from.includes("usps.com")) return "USPS";
  if (from.includes("amazon.com")) return "Amazon";
  return null;
}
```

The first match wins, so a subject containing both "shipped" and "delivered" reports "delivered". `extractCarrier(from)` maps the sender domain to UPS, FedEx, USPS or Amazon, and returns `null` otherwise.